Getting a seated creator to stand up in a UGC (user-generated content) frame might seem to need a newly generated image, but an edit of the existing photo usually handles it. A `nano-banana-2` prompt along these lines keeps the same room:

```
Edit @Image1 to change her pose from sitting to standing in the same room
```

Falling back to a compose-style prompt, which renders a fresh picture, is reserved for pose changes dramatic enough that pixel preservation is impossible in any case. That claim and that fallback rule belong to the QuickDesign skill's reference file `avatar-edit-not-regenerate.md`.